`client.beta.memoryStores.create({...})` in TypeScript, `client.Beta.MemoryStores.New(ctx, ...)` in Go and `client.beta.memory_stores.create(...)` in Python all do the same job: they create a memory store for Claude Managed Agents. A memory store is a workspace-scoped set of text documents that persists across sessions, available in public beta. The Python form takes a `name` and a `description` and returns an object whose `id` has the `memstore_` prefix.

```python
store = client.beta.memory_stores.create(
    name="User Preferences",
    description="Per-user preferences and project context.",
)
print(store.id)  # memstore_01Hx...
```